**Q: I have an MCP server script sitting on my laptop. How does my Kotlin code actually hook up to it?**

With the Model Context Protocol (MCP) Kotlin SDK, your client starts the local server as a process and communicates over stdio, meaning that process's standard input and output streams. The "Build an MCP client" tutorial does it in three steps:

```kotlin
val process = ProcessBuilder(command).start()

val transport = StdioClientTransport(
    input = process.inputStream.asSource().buffered(),
    output = process.outputStream.asSink().buffered(),
)

mcp.connect(transport)
```

Here `command` is the list holding the launcher and the script path, such as `node` followed by a `.js` file, and `mcp` is your SDK `Client`. The transport reads from `process.inputStream` and writes to `process.outputStream`, both buffered. Because `mcp.connect(transport)` completes the hookup, the server needs to accept MCP protocol version 2025-11-25, which this Kotlin client uses.